**How many settings does the config file need?**

A moving company's dispatch agent runs on Claude Managed Agents (beta) in a self-hosted environment. One team claims work in Python and another in Go, and the developer designing their shared config file needs the full list of queue settings.

The work poller, the SDK helper that polls the work queue and hands over each claimed session, has four options. It is `work.poller()` in Python, `new WorkPoller()` in TypeScript and `environments.NewWorkPoller()` in Go.

| Python | TypeScript | Go | Controls |
| --- | --- | --- | --- |
| `drain` | `drain` | `Drain` | Whether polling stops once the queue is empty |
| `block_ms` | `blockMs` | `BlockMs` | Wait per poll, 1 to 999 ms |
| `reclaim_older_than_ms` | `reclaimOlderThanMs` | `ReclaimOlderThanMs` | Reclaiming claimed items that were never acknowledged |
| `auto_stop` | `autoStop` | `AutoStop` | Posting a stop signal after the loop body finishes |